Tool results drove context growth in the baseline run of the Claude Cookbook context engineering notebook (March 20, 2026), in which a research agent worked with no context management. Four calls to its `read_file` tool in the first turn took context from 1,058 to 166,043 tokens. A second batch of four reads took it from 168,242 to 332,821 tokens. The turns that called `record_finding` to save a note added only about 2,000 to 2,500 tokens each.